A music-theory practice app wants its agent to stop looking up chord charts online once an exercise begins, and to set the permission rule for its built-in toolset in the same change.

Both settings live on the `agent_toolset_20260401` entry that Claude Managed Agents accepts in `sessions.update()`. The toolset's permission policy goes under `default_config`, and individual tools are switched off by name under `configs` (Python):

```python
client.beta.sessions.update(
    session.id,
    agent={"tools": [{
        "type": "agent_toolset_20260401",
        "default_config": {"permission_policy": {"type": "auto"}},
        "configs": [
            {"name": "web_fetch", "enabled": False},
            {"name": "web_search", "enabled": False},
        ],
    }]},
)
```

The session must be `idle`. Since the array replaces the old one in full, any other tools must be listed too. Later updates need to repeat `default_config` and `configs`, or the policy reverts to `always_allow` and the web tools come back on.